Halfway through the semester, Priya realizes the short setup she rushed through in her first week left most of her study preferences unset. Her roommate has a narrower problem: one part of his answers has gone out of date. Neither needs to reinstall the law-student plugin from Anthropic's claude-for-legal repository, because its setup skill, cold-start-interview, accepts two options.

To move from the quick setup to the whole interview, which a student can do at any time, Priya runs:

```
/law-student:cold-start-interview --full
```

To redo just one part of the interview, her roommate runs the command below, putting the part he wants in place of `<section>`:

```
/law-student:cold-start-interview --redo <section>
```

The skill has Claude mention both commands in the closing message of the quick start path, and the opening preamble also names `--full` as the upgrade route.